**Can people save a `.ps1` script from an SSH host with Claude Desktop? What about an `.exe`?**

The script yes, the program no. For third-party (3P) deployments, Claude Desktop v19.28495.1 (2026-12-15) widened what the value `all` means for the `remoteFileDownloads` setting. With `all`, people can now also save script files such as `.js`, `.ps1`, and `.bat` from SSH hosts and from WSL.

Programs and installers, such as `.exe` files, are still refused even when `remoteFileDownloads` is `all`. If your configuration already used `all`, it started covering script files with that release.